**The VideoCall example: props and session setup**

`VideoCall` is the complete example component in the Zoom plugin's React hooks reference for `@zoom/videosdk-react` (anthropics/knowledge-work-plugins, partner-built/zoom-plugin). It accepts three string props, `topic`, `token` and `userName`, and hands them to `useSession`, the hook that manages a Zoom video session's lifecycle. The fourth and fifth arguments are `undefined`, meaning no session password and the default idle timeout.

```tsx
interface VideoCallProps {
  topic: string;
  token: string;
  userName: string;
}

const { isInSession, isLoading, isError, error } = useSession(
  topic, 
  token, 
  userName,
  undefined, // no password
  undefined, // default idle timeout
  {
    disableVideo: false,
    disableAudio: false,
  }
);
```